**With OAuth on every server and locked-down networking, do MCP tunnels become HIPAA eligible?**
*I assumed eligibility depended on how well I harden the deployment.*

Hardening is your responsibility, but it isn't the same thing as eligibility. MCP tunnels on Claude Platform, the research-preview feature for calling private Model Context Protocol (MCP) servers from Claude Managed Agents or the Messages API, have a HIPAA status of "Not eligible." A workload that needs HIPAA eligibility is therefore not covered when it uses a tunnel. Configuring OAuth on each MCP server, restricting network access for the proxy and servers, and securing tunnel tokens and TLS private keys all remain your organization's jobs under the shared responsibility model. The feature is also not eligible for zero data retention.